**App deletion in Claude Platform OAuth (Linked billing)**

App deletion is permanent for a Linked billing app, the kind of Claude Platform OAuth app (in beta) that customers link their organizations to so that requests can be billed to them. Once the app is deleted, each customer is unlinked, billed requests are refused, all of the app's OAuth tokens are revoked, and its client ID no longer works. Anthropic sends customers no email about it, which leaves the developer to warn them beforehand.